Out of habit from writing command-line manuals, a technical writer named Ingrid marks every fill-in-the-blank value with angle brackets. In her Claude Code skill, a `SKILL.md` file of reusable instructions, the habit backfires: the `description` and `when_to_use` fields in the file's YAML frontmatter display her `<branch>` as `&lt;branch&gt;`. She wants the placeholder to stay inside her sentences, where it reads naturally.

Square brackets solve this. Claude Code displays `<` and `>` in those two fields as `&lt;` and `&gt;`, but a placeholder in square brackets displays as typed. Ingrid replaces each `<branch>` with `[branch]`:

```yaml
description: Draft release notes for [branch]
when_to_use: Use when someone asks what changed on [branch]
```

Both lines now display the placeholder as `[branch]`, and she did not need to add another frontmatter field.